A team that writes Java and wants to build on Claude Platform should check what exists for that language first. Calling the Claude API is supported, and so is tool use with annotated classes, which carries beta status. Both come from the Anthropic Java SDK. A design that depends on the Agent SDK can't be carried out in Java yet, since the Agent SDK hasn't been made available for that language.